A push to `refs/heads/main` in one specific repository belonging to one specific owner is the only case that Anthropic's example federation rule for the Claude API accepts. The JWT must carry `"event_name": "push"`, `"ref": "refs/heads/main"`, `"repository_id": "123456789"` and `"repository_owner_id": "987654321"`, and each expected value is given as a string rather than a number. These four pairs sit under `match.claims` in the body of `POST /v1/organizations/federation_rules`, the beta Create Federation Rule endpoint.